"Core MCP features" is the first section of the Claude Academy course "Model Context Protocol: Advanced Topics", where MCP stands for Model Context Protocol. Three topics make it up: sampling, log and progress notifications, and roots. Every topic lesson is paired with a walkthrough directly after it, so the six lessons run in this order: "Sampling", "Sampling walkthrough", "Log and progress notifications", "Notifications walkthrough", "Roots" and "Roots walkthrough".